**Adapting an event loop for workflow runs**

An event loop that answers tools only when the session goes idle needs a change before it serves dynamic workflow runs in Claude Managed Agents (beta). A run spreads work over many threads, and one of them can wait on your client while the rest keep going. As long as they do, the status reads `running` and the `requires_action` idle you were waiting for isn't sent. Move the handling to the moment the call appears on the stream, keyed on `agent.custom_tool_use`, `agent.mcp_tool_use` and `agent.tool_use`.